Two questions stall Yuki's architecture diagram for a 3D-printing shop's engineering assistant: where do the agent's shell commands execute, and how is the model told to switch into its thorough, many-helper behavior?

Claude Platform's Python orchestration mode example answers both. Its shell access is the Anthropic-defined bash tool, which the example runs locally with no sandbox, so that box belongs on Yuki's own machine. Sandboxing should be added before any use beyond local experimentation.

The switch is not an API parameter. Mode reminders arrive as mid-conversation system messages, appended after the user turn:

```python
self.messages.append({"role": "user", "content": user_input})
self.messages.extend(self._due_system_messages())
```

Each due reminder has the shape `{"role": "system", "content": MODE_ENTER}`, with `MODE_REFRESH` and `MODE_EXIT` for the periodic refresher and the exit notice. This placement leaves the cached prefix untouched. Yuki should check that her model and platform support these messages.